The plugin-name prefix, such as `my-plugin:`, is what Claude Code puts on a plugin's skills and agents. After you migrate a `.claude/` setup into a plugin, the original files keep loading for as long as they remain under `.claude/`, and the prefixed copies load alongside them. A skill is therefore available twice, as `/deploy` and as `/my-plugin:deploy`, and both commands work. An agent is doubled too: Claude sees `reviewer` and `my-plugin:reviewer` as two separate subagents.